**Content capture checkboxes and new sessions**

The Content capture checkboxes, under Monitoring in Organization settings > Data and privacy, choose which content Cowork's OpenTelemetry events carry in addition to metadata. A new Cowork session follows the selection that is saved when it starts, and new chats in the unified Claude experience can follow it too. A Cowork session that runs on the user's computer reads the selection at start, and it carries no content if it can't read it. Cowork monitoring is available on Team and Enterprise plans, and the checkboxes aren't available to every organization yet.